Which tool changed, and at which character? For a harness losing reasoning on a Claude API model with preserved thinking (Claude Fable 5.1, say, where replayed `thinking` blocks must match their conversation), the answer can be as exact as `tools: lookup_order description changed at char 23: "...order by id." -> "...order by id. Today is 2026-09-02."`. Dropped turns appear by index and role, as in `messages[1..2] removed (assistant, user)`. The Python script `prefix_diff.py` prints these as attribution lines; they quote conversation content, so do not share the output.